What role does a collaborator hold on a Claude project, and since when? The Claude Compliance API's List project collaborators endpoint answers both questions for every entry, whether the grant went to a user, a group, an organization or an organization-level role. The project role, one of `"admin"`, `"editor"`, `"owner"` or `"viewer"`, is in the `role` field. The moment of the grant, written as an RFC 3339 timestamp such as `2019-12-27T18:11:19.117Z`, is in `granted_at`. The kind of collaborator is in `type`.